**How does the advisor know what the problem is if nobody passes it arguments?**

It reads the conversation. In the advisor tool, a beta feature of the Messages API, the executor model (the one doing the task) triggers a call by emitting a `server_tool_use` block named `advisor`, and that block's `input` is `{}` every time. Nothing can travel to the advisor model through it, so the executor controls only when the call occurs.

The server assembles the advisor's view from the transcript: your system prompt, the tool definitions, earlier turns and tool results, and the text the executor has written so far in the current turn. Don't count on the executor's thinking blocks being included, because a plan that exists only in thinking might never reach the advisor.